**BigCommerce Sales & CRO - Automations.app: Scope of the Plugin**

BigCommerce Sales & CRO - Automations.app is a plugin listed in the Claude marketplace. Its starting point is the URL of a BigCommerce store. According to the listing, the plugin audits that URL to find what is costing the store sales.

The abbreviation in the plugin's name, CRO, stands for conversion rate optimization, the practice of raising the share of visitors who complete an action such as a purchase. CRO is also the first subject named among those that the plugin's ten skills cover. The listing gives the others as product pages, checkout drop-off, Multi-Storefront, coupon profitability, gamified and exit-intent popups, embedded signup forms, and email marketing. Checkout drop-off refers to shoppers who begin checkout and leave before finishing, and an exit-intent popup is one shown when a visitor appears about to leave.

Auditing is one part of what the listing describes. Planning is another: the plugin can be used to plan three named kinds of automation, which are welcome, abandoned cart, and win-back. These address, in turn, new contacts, shoppers who left items unpurchased, and past customers who have stopped buying.

Measurement is the third part. The listing says the plugin can be used to measure incremental orders and profit, where "incremental" means additional to what the store would have had otherwise.